Code that sends a `sampling/createMessage` request from a Model Context Protocol (MCP) server, or that declares `ClientCapabilities.tasks.requests.sampling` on a client, depends on a feature marked for eventual removal. Those two identifiers are the ones named for Sampling, the mechanism by which servers obtain LLM completions through the client. SEP-2577 (created 2026-04-14) is the proposal that deprecated it, and such code continues to work while the deprecation period runs.